**I assumed I had to finish `cost-optimize` before touching invalidated thinking on Claude Mythos 5.1. Is it a prerequisite?**

It is not. The `/claude-api` workflows `cost-optimize` and `preserved-thinking-migration` are siblings, so you can start on the thinking breaks right away. They do overlap. On a preserved-thinking model like Claude Mythos 5.1, an edit to previously sent content invalidates later `thinking` blocks, and most such edits also restart the prompt cache. A thinking fix therefore usually shows up in your cache-hit numbers as well. The overlap runs the other way too: a prefix edit that `cost-optimize` finds while auditing for mid-task cache-breakers is the same finding as a thinking break.